Four parts decide whether a suggested schedule change is actionable: the move with its implied changeover, the jobs it displaces, the commitments still missed afterwards, and an explicit account of what was and was not checked. If even one of these is absent, the suggestion should not reach the scheduler at all. Anthropic's Claude for Manufacturing plugin sets this requirement for the reschedule proposal in its daily-production-report skill.